The sales lead at a five-person IT services firm argues with his partner about what counts as a win, how long deals take, and which ones have gone quiet. The growth-pulse skill in Anthropic's Small Business plugin fixes these definitions for the numbers it pulls from HubSpot:

- Win rate is deals closed-won divided by deals resolved.
- Cycle time is the median number of days from create to close, counted for won deals only.
- Stalled deals are those with no activity in 14+ days, or with a close date in the past while still open.
- Response speed is the time from contact creation to the first logged activity.

Under these definitions, a deal he lost doesn't enter cycle time, and an open deal whose close date passed last week counts as stalled even if someone called the client yesterday.